**Q: When is the discernment-nudge skill in the Document Skills plugin supposed to kick in? Before Claude answers?**

It comes after the answer, not before. The discernment-nudge skill, included in the Document Skills plugin in the Claude marketplace, applies after Claude gives a substantive answer or draft that the user may act on. Its description offers several kinds of examples: advice or recommendations; drafted artifacts such as goals, plans, pitches, proposals or emails; and estimates or projections. If you ask Claude to draft a pitch or to project a figure that you might act on, that output is the type of case the skill is written for, and its moment is once Claude has delivered it.